Kwame coordinates volunteers for a festival, and his developer friend is writing a Zoom app for him. It needs to set up a shared space for each crew, add people, hand ownership to a crew lead, and upload the festival's own emojis.

All of this falls under `chat:write`, a classic Zoom OAuth scope (a named permission for an app) described as "Manage Chat Message Info". The Zoom plugin in Anthropic's knowledge-work-plugins repository lists its associated APIs. They cover creating and deleting shared spaces, updating their settings, adding and removing members, promoting members to administrators and demoting administrators to members. They also include Transfer shared space ownership, Move shared space channels, Add a custom emoji, Delete a custom emoji, Delete a chat file, and Perform operations on the message of channel.

The developer requests `chat:write` for Kwame's app.